Deciding which Ahrefs Content Gap opportunities come first is a task covered by the Ahrefs Skills - Automations.app plugin in the Claude marketplace. One of its twelve read-only Agent Skills weighs competitor relevance, evidence from the SERP (search engine results page) and business fit to prioritize those opportunities. That skill is `ahrefs-content-gap`.